**Given one connector, how do I find the roles tied to it? Working in TypeScript.**

Call the `rbacRoles` sub-resource that sits under connectors. In the beta namespace of the Anthropic TypeScript SDK, it lists the RBAC (role-based access control) roles for a single connector:

```ts
client.beta.organization.connectors.rbacRoles.list(connectorID, { ...params })
// -> BetaConnectorRBACRolesPageCursor
```

The first argument is the connector's ID. The request is GET /v1/organizations/connectors/{connector_id}/rbac_roles, and the return type is `BetaConnectorRBACRolesPageCursor`. A similarly named method, `client.beta.organization.rbacRoles.list({ ...params })`, takes no connector ID and calls GET /v1/organizations/rbac_roles, so check that `connectors` is in the chain.